**More reasoning on hard stock questions, less on easy ones**

A developer running an inventory agent on the Claude API may decide that it should reason more deeply before answering, or spend fewer tokens doing so. Either way the procedure has two steps: change one setting, then look at the output token count and the thinking token count for the turn to see what moved. Thinking is included in the output total, so both numbers are worth watching together. The setting to change is effort.